`expansion-kickoff` is a skill in the employment-legal plugin, part of Anthropic's claude-for-legal GitHub repository. It starts an international expansion project for a new country. The skill does five things: it gathers intake, runs EOR (employer of record) vs. entity framing, drafts cross-functional questions, surfaces country-specific flags, and creates a persistent tracker. As with every output of the plugin, what it produces is a draft for attorney review and not a legal conclusion.